`/rewind` and `/diff` are two built-in Claude Code commands that deal with changes already made in a session. `/rewind` rolls the conversation, your code, or both back to an earlier checkpoint. `/diff` opens an interactive viewer that shows uncommitted changes and per-turn diffs, meaning the changes broken out by turn of the conversation.